**Q: My team lives in Slack and keeps sending me spreadsheets with "can you look at this?" Is there a worked example of having Claude do that analysis right in Slack?**

Yes. The Claude Cookbook recipe "Build a Slack data analyst bot with Claude Managed Agents", published April 8, 2026, covers this case. It takes the Managed Agents data analyst agent from an earlier notebook, `data_analyst_agent.ipynb`, and wraps it in a Slack bot written in Python with Bolt for Python, Slack's official framework for building apps.

A teammate mentions the bot with a question and attaches a CSV, for example `@databot what's driving Q1 revenue?` with `sales.csv`. The bot posts a narrative report back to that Slack thread. You need a Slack workspace to run the bot, although you can read through the code without one.